**How to Work Out the Legal Terms of a Contribution to MCP**

Use these steps before sending work to the Model Context Protocol (MCP) project.

1. **Identify the legal home.** The project is established as "Model Context Protocol a Series of LF Projects, LLC". The policies that apply to the project and its participants are at https://www.lfprojects.org/policies/, and they include the guidelines on trademark usage. LF Projects, LLC must also approve any governance change that the project approves under its governance document.

2. **Classify the work.** MCP licensing separates code and specifications from other documentation.

3. **For code or specification text, use Apache 2.0.** These contributions must be made under the Apache License, Version 2.0, which MCP calls the "Project License". The text is at https://www.apache.org/licenses/LICENSE-2.0. Outbound code and specifications, meaning what the project releases, carry the same license.

4. **For other documentation, expect Creative Commons.** Documentation that is not a specification is made available under the Creative Commons Attribution 4.0 International license, found at https://creativecommons.org/licenses/by/4.0.

5. **Treat any other license as an exception.** The Core Maintainers, the group that drives overall project direction, may approve an alternative open license or licenses for inbound or outbound contributions. They do so on an exception basis, and the alternative has to be an open license.

6. **Keep your copyright.** No contributor or copyright holder is required to assign copyright to the project. The copyright holder retains the copyright in each new contribution as an independent work of authorship.